**The first host rule for Docker Compose tunnel setup**

The first host is the only host on which to run setup for a Claude Enterprise MCP tunnel deployed with Docker Compose. Running setup on an added host carries two risks: it can add a second certificate authority (CA) to the tunnel, and it can replace that host's certificate. The rule applies whether setup runs with a setup token or without one.